**Q: I read somewhere that MCP Events has built-in types like `mcp.task.updated`. Can I subscribe to that to learn when a long task finishes?**

Those types aren't defined features. SEP-3415, the MCP Events extension proposal created 2026-10-05, raised reserved event types only as open questions. The examples were `mcp.resource.updated` (arguments `{uri}`), `mcp.{tools,resources,prompts}.list_changed` and `mcp.task.updated` (arguments `{taskId}`). Even whether to reserve an `mcp.*` event-name prefix was left undecided. For task state transitions, the SEP names two existing routes: poll `tasks/get`, or receive `notifications/tasks` on a live `subscriptions/listen` stream.